`A connector at that address is on your claude.ai account, but Claude Code can't use it` is printed by `claude mcp add --web`, the Claude Code command that adds a remote Model Context Protocol (MCP) server to claude.ai as a connector. The command stops there. Run `/mcp` in the project where you ran the command and turn the connector on. If your MCP settings or your organization's policy block it, check `deniedMcpServers` and `allowedMcpServers`, or ask your administrator.